**`advisor()` and its trouble triggers in the suggested prompt**

`advisor()`, as Anthropic's suggested timing block presents the beta advisor tool (`advisor_20260301`, Claude Messages API) to an executor model, accepts no parameters. The task, each tool call and each result are forwarded to the stronger advisor model automatically. The block also names two mid-task triggers: being stuck, described as "errors recurring, approach not converging, results that don't fit," and considering a change of approach.